**Amazon Bedrock and Vertex AI: which accounts get the preserved-thinking 400**

On Amazon Bedrock and Google Cloud Vertex AI, the preserved-thinking 400, returned when a replayed `thinking` block no longer matches its conversation, depends on account history for some models. For Claude Fable 5.1, Claude Opus 5.5, Claude Sonnet 5.5 and Claude Haiku 5.5 with `prefix_mismatch_behavior` unset, it applies to accounts and projects that first used Claude on that platform on or after August 31, 2026. Earlier accounts and projects might or might not get it.